Committing documentation changes to a pull request branch takes three pieces of setup: write access (`contents: write`, `pull-requests: write`, `id-token: write`), a checkout of the PR branch itself, and tools for file edits and git, given as `Read,Write,Edit,Bash(git:*)`. All three appear in the Documentation Sync on API Changes example of the Claude Code Action solutions guide, whose checkout step looks like this:

```yaml
- uses: actions/checkout@v6
  with:
    ref: ${{ github.event.pull_request.head.ref }}
    fetch-depth: 0
```